A karaoke app writes parody lyrics while the party waits, so seconds matter. Its developer has a snippet from an earlier Claude Opus 5 project on the first-party Claude API, which sends a beta flag with each Messages request, and wonders how much of it to copy. The new app uses Claude Opus 5.5 on Claude Models on Google Cloud (Anthropic managed).

Fast mode is the feature that fits, and for Claude Opus 5.5 on this platform it needs a single field in a plain Messages request:

```json
"speed": "fast"
```

The `fast-mode-2026-02-01` beta flag from the old snippet is left out. That flag belongs to the research preview of fast mode for Claude Opus 5 on the first-party API. The model matters too: Claude Opus 5 has fast mode only on the Claude API, not on this platform.